# Design Note: One Agent Loop for Comparing Context Strategies

**Goal.** The Claude Cookbook context engineering example (March 20, 2026) compares three Claude API features on one research task: compaction (summarizing the conversation, beta), tool-result clearing (dropping old tool output, beta), and the memory tool (notes stored outside the context window).

**One loop.** The Python function `run_research_session` works with or without a context-management configuration, so the same code serves the baseline and the managed runs.

**A fixed tool set.** Every run starts from three custom tools: `search_files` for keyword search over filenames and contents, with matching paths and a short excerpt as output; `read_file` for a document's full text by path; and `record_finding` for freeform findings.

**Memory is opt-in.** The memory tool spec joins the tool list only if the caller supplies a `memory_handler`. The baseline, clearing and compaction runs therefore have no memory tool.

**Common measurements.** Each session returns the same record:

```python
SessionResult = namedtuple(
    "SessionResult",
    ["messages", "notes", "token_trajectory", "events",
     "tool_counts", "file_reads", "hit_limit", "final_text"],
)
```

`token_trajectory` lists (turn, total context tokens). The total adds cache-read and cache-created tokens to `usage.input_tokens`, because that field alone excludes cached tokens and would show dips that are only cache hits. `events` describes compaction and clearing events, `tool_counts` maps tool names to call counts, and `file_reads` lists (turn, path) for every `read_file` call. `hit_limit` is True if the session ended by hitting the context window.

**Practical advice.** Each added layer means more settings to tune and more interactions to understand. The cookbook's advice is to adopt first whichever feature addresses the bottleneck seen in practice.